`source use-node-24` switches the current shell in a Claude Managed Agents (beta) cloud sandbox to Node.js 24. Without the switch, `node` runs Node.js 22, the default. Both versions come pre-installed in `cloud` environments, together with four package managers: npm, Yarn, pnpm, and Bun.

```bash
source use-node-24
```